**Does a coordinator that delegates reading still need the web?**

It does when verification is its job. In the Claude Managed Agents (beta) research example, a cheaper worker does the bulk reading and reports findings with sources, and the lead then checks those sources on its own. Each thread gets tools from its own agent's config, so web access enabled on the worker does not cover the lead. The lead's Python `tools` list therefore carries this entry:

```python
{"type": "agent_toolset_20260401",
 "default_config": {"permission_policy": {"type": "auto"}},
 "configs": [{"name": n, "enabled": True} for n in ("web_fetch", "web_search")]}
```

The two tools that it turns on by name are `web_fetch` and `web_search`.